# Design note: labels for an admin timeline built on the Claude Compliance API

Our timeline turns activities from `GET /v1/compliance/activities` into one-line labels. This note fixes the wording for two billing activities and for three entry types found in the `updates` array of `environment_updated` activities.

**Billing rows.** `extra_usage_billing_enabled` is labeled "Usage credit billing enabled" for the organization. `extra_usage_credit_granted` is labeled "Promotional usage credit claimed", because the event records the claiming of a grant.

**Network rows.** A `network` entry may reflect a new mode, an allowlist edit, or a change in whether package-manager or MCP server egress is allowed, so the generic label is "Networking settings changed". We show `previous_value` and `current_value` beside it. The values `"limited"`, `"unrestricted"` and `"unspecified"` display as they are. Older records may carry `"custom_only"` or `"package_managers_and_custom"`; we render those as "limited (earlier form)".

**Script rows.** An `init_script` entry concerns what Claude Code calls the setup script. The row has no script viewer, since the script is never recorded. It shows `previous_size_bytes` and `current_size_bytes`, plus `previous_sha256` and `current_sha256`, the lowercase-hex SHA-256 digests of the UTF-8 bytes. A size of 0 with the empty-string digest displays as "no script".

**Product rows.** A `products` entry concerns which products may start new sessions in the environment. The label reads "Allowed products set (or possibly set)", since the entry also appears where the outcome of a failed change is not known. We list `current_products`, for example `claude_tag`, and an empty list displays as "all products". The field is optional, and there is no "before" column because the earlier list is not recorded.